The founder of a five-person IT consultancy wants to see how many deals sit at each stage, how often the team wins, and which salesperson is carrying the load.

Anthropic's small-business plugin covers this through its report-builder skill, which uses HubSpot, a CRM, for pipeline and customer metrics:

| Metric family | Where it comes from |
|---|---|
| Deal counts by stage | CRM deals search |
| Win rate, cycle time | Deals with close dates and outcomes |
| Weighted pipeline | Deal value times stage probability |
| New contacts, lead sources | Contacts with create date and source property |
| Deal owner performance | Deals grouped by owner |

The founder's question about salespeople is answered by grouping deals by owner. The skill attaches a caution to this data: CRM deal values are forecasts, so revenue in a report that also uses accounting data comes from the books.